# Supporting two desktop backends with one computer use integration

Imagine a product that drives either of two environments through the Claude API's computer use toolset. Backend A can capture any part of the display at full resolution. Backend B can only produce whole-screen images.

**What both backends share.** Each call arrives as a `tool_use` block whose `name` is one of 17 member tools and whose `input` holds just that member's parameters; there is no `action` field to switch on. The router matches on the pair (`toolset_name`, `name`). The value `"computer"` in `toolset_name` is what separates a computer action from a custom tool that happens to be called `screenshot`, and later toolset versions can introduce further members. Both backends answer `screenshot` (input `{}`) with a full-display image and `cursor_position` (input `{}`) with the `[x, y]` location as text.

**Backend A keeps `zoom`.** Nothing needs switching on, because every member starts enabled:

```json
{"type": "computer_toolset_20260801"}
```

Given `region: [x0, y0, x1, y1]`, the top-left and bottom-right corners, the backend grabs only that area at full resolution. It then fits the image within its normal screenshot dimensions and keeps the aspect ratio intact. That makes button labels, line numbers and sidebar file names readable when a downscaled screenshot would not show them clearly.

**Backend B withholds `zoom`.** Leaving the member enabled and failing each call is the wrong pattern. `configs`, keyed by member name, turns it off:

```json
{
  "type": "computer_toolset_20260801",
  "configs": {"zoom": {"enabled": false}}
}
```

**The fallback branch.** Should either backend receive a call for a member that is withheld or not implemented, it replies to that block with a `tool_result` carrying `is_error: true`.